An interface designer at a clinic software firm has just shipped an AI feature and is asked whether the design is now finished. She suspects it is not and wants a peer's view.

Seth Hain, SVP of R&D at Epic, the company behind MyChart, said in a Q&A with Anthropic that the user experience needs to continue to adapt. In his words, "The AI we use today needs to help acclimate folks across healthcare to what is continuing to come." He said a number of people at Epic spend a lot of time on this: thinking about how product design evolves through different stages as both the models and the agentic capabilities continue to improve, and helping users activate these tools effectively. Hain raised the point while explaining how to build trust in AI in a clinical setting.